A routine Slack cleanup can remove data that an integration expected to fetch later. When someone deletes a channel in Slack, removes a channel, or disconnects a Slack workspace, the associated Claude Tag session transcripts are deleted too, and the Compliance API can no longer return them. If your organization has to keep Claude Tag transcripts, the safeguard is a copy in your own archive, made at ingestion time.